To block Microsoft 365 content in Claude Desktop by its Purview label, an administrator lists the labels on the Microsoft 365 entry among the managed MCP servers. Coverage spans Outlook email and, in OneDrive and SharePoint, files of five kinds: Word, Excel, PowerPoint, PDF and MP4. Older apps enforce less, with releases earlier than 5.1231.0 blocking either files alone or nothing, so updating came before relying on the setting. The release of 2026-11-12, v5.11492.0, documented this field as `sensitivityLabels` within `managedMcpServers`.